**Lazy authentication for Claude connectors**

Lazy authentication, sometimes called mixed auth, is a way to build an MCP (Model Context Protocol) server used as a Claude connector so that OAuth sign-in is deferred. Claude can connect to the server, list its tools, and call public tools, the ones that don't need the person's account, with no sign-in. The request to sign in arrives only when Claude calls a protected tool that acts on the user's data. The server's authentication gate, the check in its HTTP handler that refuses protected calls, is never reached by connecting or by listing tools.